Planning a complaint over a stolen customer database, a litigation associate wants to add every state-law claim he can think of alongside the trade secret count. The infringement-triage skill in the ip-legal plugin, from Anthropic's claude-for-legal repository, raises a caution about this in trade secret mode.

It tells Claude to flag preemption wherever state tort claims such as unfair competition, conversion or breach of confidence might be preempted, meaning displaced, by the UTSA, the trade secret statute applied at state level. The flag is needed because jurisdictions differ: the skill notes that some preserve contract claims, while others preempt most tort claims addressing the same facts. The associate runs `/ip-legal:infringement-triage`, supplies the jurisdiction during intake, and receives preemption as a flagged issue. The skill does not conclude, so an attorney decides which claims survive.